Bioinformatician Wen spends each Friday at the keyboard walking an AI through the same routine: paste, prompt, check, prompt again. The moment he steps away for a meeting, all progress stops.

The Claude Academy course AI Fluency for Scientists (beta) names this limit: in a chat you direct every step, so the AI saves time only while you are there. Its section "Learn to work agentically" addresses it. Working agentically here means handing over a whole workflow, and the section also teaches how to know whether the result can be trusted.

By the end of that section Wen would have two things: a tested skill that does part of his work the way he would, and an agent that reports on his field every week.